`stream` and `send` are two methods under `client.beta.sessions.events` in the Python SDK, and Claude Managed Agents (beta) uses them in that order. `stream` opens the session's event feed in a `with` block. `send` is called inside the block to deliver a `user.message` event. A `for` loop over the stream follows and reads events as they arrive.

```python
with client.beta.sessions.events.stream(session.id) as stream:
    client.beta.sessions.events.send(
        session.id,
        events=[{
            "type": "user.message",
            "content": [{"type": "text", "text": "Write a script that prints ten squares"}],
        }],
    )
    for event in stream:
        print(event.type)
        if event.type == "session.status_idle":
            break
```